**Q: Before I add Windsor.ai for Search Ads to Claude, can someone list the skills, commands and agents that come with it?**

Windsor.ai for Search Ads includes five skills, four slash commands and one agent. The skills are `google-ads`, `microsoft-ads`, `search-ads-get-started`, `search-ads-insights` and `search-ads-manage`. Two of them are tied to a single platform, and the other three cover setup, reporting and confirmed changes. The slash commands are `/campaign-report`, `/pacing`, `/search-terms` and `/wasted-spend`. The single agent is `search-ads-analyst`, intended for multi-step work across Google Ads, Microsoft Ads (Bing Ads) and Yahoo! JAPAN Ads.